Years of network policy at an engineering firm send cloud traffic through a server that a contractor operates. Oskar, the administrator, pointed Claude Desktop at it and now wants terminals to follow.

If **Bedrock base URL**, or the same field for another cloud provider, is filled in on the Enterprise Admin Console's **Connection** page, Claude Code sends model requests to that address, as Claude Desktop does. Oskar should check who runs it. That party receives developers' prompts and whatever signs each request: a token from the **Helper script** or identity provider, a Google Cloud or Azure token, or an AWS signature and session token. The credential can come from a developer's own cloud sign-in.

Version matters too. Claude Code before 2.1.336 uses the provider set on the computer, and it doesn't start if the computer sets none.